Two engineers at a company that makes a genetics study app agree that declined questions should go to another model, and neither wants to write retry code. One prefers a single network round trip per question. The other would like to configure it once and be done.

The Claude API has an option for each preference, and both are in beta. They act on a refusal, a response that a safety classifier declined.

| Option | How it works | Limit |
| --- | --- | --- |
| Server-side fallback (beta) | The API retries inside one request | Only permitted models can be named |
| Client-side fallback (beta) | One setting on the SDK client | Each retry is another request |

Server-side fallback suits the first engineer, provided the model they want is a permitted one. Client-side fallback suits the second, as the app already uses the SDK, if extra requests are acceptable.